Your answer to a tool call can be overdue even though the session never went idle. Claude Managed Agents (beta) allows this when workflow runs are open or when async tools are in use: the call waits while the session carries on. The arrival of the call's event is your cue to respond. For sessions with async tools, extend your periodic checks beyond idle sessions to those whose status reads `running`.